`block.text()` returns an optional value for each content block of a Claude Managed Agents agent-message event in the Anthropic Java SDK's beta API. The blocks come from `event.asAgentMessage().content()`. Because the text block may be absent, code unwraps it with `ifPresent` and then calls `text()` a second time, on the text block, to get the words to print.

```java
if (event.isAgentMessage()) {
    event.asAgentMessage().content().forEach(block ->
        block.text().ifPresent(textBlock -> System.out.print(textBlock.text())));
}
```